**Q: I keep seeing the phrase "unified Claude." Is that a new model, or something else?**

It refers to a product change. In Anthropic's on-demand webinar "Unified Claude: What it means for admins," the term names the result of bringing two things together: Chat and Cowork. According to the webinar, they are coming together into a single, simpler Claude experience. That experience spans three surfaces, which are web, desktop, and mobile. So when you read "unified Claude" in this context, take it as shorthand for Chat and Cowork combined into one Claude experience that is offered across all three of those surfaces.